**Logged in, but claude.ai skills still don't sync**

A user can be signed in to Claude Code with a claude.ai account and still see none of the account's skills download in the terminal. In a session without `CLAUDE_CODE_SYNC_SKILLS`, other credentials can be the cause. One case is a profile or federation credential that ranks above the login. The other case is that one of three values has been set: `apiKeyHelper`, `CLAUDE_CODE_OAUTH_TOKEN`, or `ANTHROPIC_AUTH_TOKEN`.